`project.json` is a file name with a special effect in the clinical-trial-forecast skill, which estimates a clinical trial's probability of success in Claude Science. If a file with that name sits at the top of the run folder's `uploads/` directory, where the user's source files go, it replaces the run's setup step. The skill's README, in the anthropics/life-sciences repository, mentions this as part of its warning that text in the user's files can steer the agents.